Aiko maintains a wrapper that several teams use to fetch role details. Her error handling treats every HTTP 400 as the same case, and a support thread shows two failures with that status that she would like to tell apart.

Her wrapper calls the Claude API's Get RBAC Role endpoint, `GET /v1/organizations/rbac_roles/{rbac_role_id}`, part of the RBAC Roles API that only Claude Enterprise organizations can use. Two of the endpoint's specific error codes share status 400: `organization_type_not_supported` and `parent_organization_required`. Since the status is identical, the way to separate them is the value of `error.details.error_code` in the response body.

Aiko gives each of the two codes its own branch. She leaves a default branch in place as well, because the endpoint can also return the general HTTP errors of the Claude API.